# How to turn on web tools for self-hosted Claude Managed Agents

A self-hosted Claude Managed Agents server starts with `web_search` (searching the web) and `web_fetch` (reading pages) disabled. The steps below make both tools available to agents.

Consider the data flow before you begin. A search query or a fetched URL can contain text from a session. That text can reach the search service that your inference provider uses, and it can reach the sites that an agent reads.

**1. Check the inference provider.** The provider runs the tools, so verify that it supports the web tools that your agents need.

**2. Check the model gateway, if you use one.** Ask the gateway's owner to confirm that it forwards both tool definitions, `web_search` and `web_fetch`, unchanged to a provider that runs them. Do this before you change any setting. A gateway that rejects the definitions makes every turn fail for agents that use the default toolset.

**3. Edit the settings file.** Add this YAML block to the server's settings file:

```yaml
web_tools:
  enabled: true
```

**4. Apply the change.** Editing the file is followed by applying the change to the server.

Once these steps are done, what a given agent can read depends on that agent's own web search and web fetch restrictions, just as on the hosted service. An agent configured with narrow restrictions stays within them after the server-wide switch is turned on.